**How long will my full Claude eval take? I'm guessing ten minutes or so.**

A guess isn't a usable estimate here; measure and scale instead. Time the pilot, the small trial run on a subset of inputs, from start to finish, and multiply by the ratio of full cases to pilot cases:

```
(pilot wall-clock) × (N cases / M pilot cases)
```

For example, if a pilot of 5 cases takes 3 minutes and the full set has 100 cases, the estimate is 3 × (100 / 5) = 60 minutes. That figure is the Z in the summary given before the paid run starts, in the form "N cases × R reps on `<model>`, ~Z minutes". Intuition should never supply that number.